**Q: Vuetify MCP URL and transport?**

The hosted endpoint for Vuetify MCP is:

```
https://mcp.vuetifyjs.com/mcp
```

It is served over streamable HTTP. Vuetify MCP is the official hosted Model Context Protocol (MCP) server for the Vuetify ecosystem, so this is the address that an MCP client such as Claude, Cursor or Grok connects to. The public documentation tools behind this endpoint can be used with no account, whereas creating or updating Bins, Playground demos or vtfy.link short URLs calls for Vuetify One OAuth.